Players of a browser puzzle game keep reporting a frozen level. The studio's Python agent should watch the page's console messages while it plays, without loading other addresses. The developer's first idea is to copy the driver class and delete methods.

No copy is needed. In the beta browser toolset of Anthropic's Python SDK, each action Claude can call, such as `navigate` or `read_console`, is a member, and the `configs` option holds per-member settings:

```python
browser = MyBrowser(
    backend, configs={"read_console": {"enabled": True}, "navigate": {"enabled": False}}
)
```

`MyBrowser` stands for the studio's own subclass of `BetaAbstractBrowserToolset20260801`, and it must implement `read_console`. Enabling a member the class lacks is a configuration error unless the class overrides `execute`. Only the two members that change appear in the dictionary; nothing else has to be listed.